**Worked example: a fail-fast check with the Anthropic Python SDK**

Suppose a developer wants a small script that sends one message to `claude-opus-5-6` and reports promptly if no answer arrives. The developer's API key is not scoped to a single workspace.

After `pip install anthropic`, the script looks like this:

```python
import anthropic

client = anthropic.Anthropic(
    default_headers={"anthropic-workspace-id": "wrkspc_..."}
)

try:
    client.with_options(timeout=5.0, max_retries=0).messages.create(
        model="claude-opus-5-6",
        max_tokens=1024,
        messages=[{"role": "user", "content": "Hello"}],
    )
    print("ok")
except anthropic.APITimeoutError:
    print("timed out")
```

Each piece answers one requirement.

The `default_headers` argument deals with the key. Since the key isn't tied to one workspace, the `anthropic-workspace-id` header names the workspace, with the real `wrkspc_` ID filled in where the placeholder stands.

`with_options()` applies the five-second timeout and the retry setting to this one Claude API call. The `client` object keeps its own configuration, so any later request made directly on it is unaffected.

Setting `max_retries=0` turns retries off. This matters for a fail-fast check because timed-out requests are retried according to `max_retries`, and repeat attempts would delay the report. The same setting can be placed on the client, as `anthropic.Anthropic(max_retries=0)`, when every call should behave this way.

Finally, the `except` clause names `anthropic.APITimeoutError`, the exception that the SDK raises on timeout.